**Looking up one specific plugin version from Go**

Fetching a particular version of an organization plugin means a GET request to /v1/organizations/plugins/{plugin_id}/versions/{version}, which produces an `*anthropic.BetaPluginVersion`. The path has two placeholders, but the matching Go signature has only one positional string, and it holds the version, not the plugin ID. The remaining argument after it is an `anthropic.BetaOrganizationPluginVersionGetParams` value. Anthropic's Go SDK names this beta call `client.Beta.Organization.Plugins.Versions.Get`.

```go
client.Beta.Organization.Plugins.Versions.Get(
    ctx context.Context,
    version string,
    params anthropic.BetaOrganizationPluginVersionGetParams,
) (*anthropic.BetaPluginVersion, error)
```